**How `/scaffold-commerce-agent` treats guest sessions**

`/scaffold-commerce-agent`, a command in the commerce-builder plugin from anthropics/commerce-agents, has a rule for reads that need a signed-in customer when the session is anonymous. Order history requested by a guest is its example. The backend raises an exception of its own, and `domain_error`, the hook on `BaseToolExecutor` that maps backend exceptions for the model, tells the model to ask the customer to sign in. An exception left unmapped would reach the model only as the executor's `unavailable_text`.